**Sub-tool-specific error codes in code execution**

`file_not_found` belongs to the text editor sub-tool (`text_editor_code_execution`) of the Claude API code execution tool, and it is returned when a view or edit operation names a file that doesn't exist. `output_file_too_large` belongs to the Bash sub-tool (`bash_code_execution`), which returns it when a command's output exceeds the maximum size. Unlike codes such as `unavailable`, which any sub-tool can return, each of these two is tied to one sub-tool.